**We want two approvals on Claude Tag's pull requests, but human PRs should stay as they are. Possible?**

Yes, with a required status check that you build and maintain yourself. One example is a GitHub Actions workflow that looks at the pull request's author. If the author is `claude[bot]`, the workflow fails until two people have approved, and if a person opened the pull request, it passes. On GitHub Enterprise Server, where you create your own GitHub App, match your app's `<slug>[bot]` login instead.

Make the check required in a branch protection rule or ruleset on each branch that Claude opens pull requests against. Also turn on dismissal of stale approvals when new commits are pushed, so that earlier approvals don't carry over to a later push.